The Benchling integration in Claude suits bench scientists and research associates who want to quickly find and summarize the right data, whether from Benchling or external sources, and use it to decide on next steps in their experiments. It also suits team leads and project managers who need concise summaries of ongoing work, and of its alignment with external findings, to guide project planning.